**Q: What's Cowork? A colleague says that Claude can do tasks on the desktop now instead of only chatting.**

Your colleague is describing Cowork, a desktop agent mode for Claude. In Cowork, Claude creates files, runs code, and automates workflows. Anthropic publishes guidance called "Using Cowork safely," which covers safety guidelines and sandboxing details, alongside a getting-started article. If your company uses Claude Enterprise, administrators enable and configure Cowork mode for the organization, so check with your admin about whether it has been turned on for you.